Approval has arrived for a bicycle-rental operator that runs an internal fleet-repair assistant on Claude Platform on AWS, and the admin can't find where to agree to the beta's conditions.

The terms for Enterprise Frontier Safeguards (EFS) are accepted from the Claude Console:

1. In the AWS Console, open the **Claude Platform on AWS** service page, select **Admin**, and click **Sign in**.
2. Go to the Programs page at `platform.claude.com/settings/programs`.
3. Click **Accept terms** on the **Enterprise Frontier Safeguards** card.
4. If that button is missing, click **Open Verification Portal** on the same page, then click **Accept terms** in the portal.

The Verification Portal can ask the admin to confirm the program requirements first. Accepting turns on the Compliance API, and access also needs Anthropic's record that the organization doesn't process protected health information (PHI).